**Matching latency and connection needs to an MCP event delivery mode**

A client that wants events quickly without holding a connection open is served by webhook delivery, which the client SDK picks when `WebhookConfig` is set and the server lists webhook for the event type. If keeping a connection open is acceptable, push also delivers with low latency; it requires server support and a streaming transport (stdio, or HTTP when webhook is not configured). Where neither server state nor a persistent connection is wanted, poll fits. These rules come from the non-normative client SDK guidance in MCP SEP-3415, the Events extension created 2026-10-05.